**What Anthropic holds while a Claude prompt is cached**

Memory is the only place where cached prompt data sits on the Claude API: key-value (KV) cache representations and cryptographic hashes of the content, with nothing written at rest. After the minimum lifetime ends, 5 minutes for the standard cache or 1 hour for the extended one, deletion follows promptly but not instantly. Raw prompt and response text goes unstored unless legal compliance, combating misuse, or a model's own retention requirements call for it. Prompt caching, whether automatic or explicit, is eligible for zero data retention (ZDR), though Covered Models carry restrictions.